**Compliance API: I can read a chat but not delete it with the same key. Bug?**

This is intended. `DELETE` endpoints on chats, files, projects and code artifacts require a Compliance Access Key with `delete:compliance_user_data`. A key that lacks it gets a 403 `permission_error`:

```text
Missing required scopes. Got: ['read:compliance_user_data'] Needed: ['delete:compliance_user_data']
```

Deletion has its own scope, separate from `read:compliance_user_data`, so that read-only audit keys are unable to remove content. The `Needed:` label names the scope that a delete endpoint requires. Because a key's scopes can't change after creation, the fix is to create a new Compliance Access Key with the delete scope selected.